**Q: If I pick `low` effort, will Claude Opus 5.6 let me disable thinking like my older code does?**

No. On Claude Opus 5.6, adaptive thinking is always on, and sending `thinking: {"type": "disabled"}` returns a 400 error at every effort level, `low` included. Code that ran with thinking off on an earlier model must omit the `thinking` field (`Thinking` in C# and Go). To reduce how much the model thinks, use effort, the setting for token spending, where quality holds. A Python SDK request with no `thinking` field looks like this:

```python
response = client.messages.create(
    model="claude-opus-5-6",
    max_tokens=4096,
    messages=[{"role": "user", "content": "Name three uses of a hash map"}],
    output_config={"effort": "low"},
)
```